**Q: My MCP App widget isn't showing up in Claude, but I can see the tool call in the chat. Does that mean the app loaded fine and it's just a styling glitch?**

Not necessarily. An MCP App is an app that your MCP server provides for Claude to display alongside a tool call. When that app fails to render or load correctly, the tool call usually stays in the conversation anyway, so seeing the call says little about whether the app itself came up. To find out what happened, look inside the running app. Two Claude clients support this with browser developer tools: Claude Desktop, through its Developer Tools, and the Claude iOS app, through Safari's Web Inspector on a connected Mac.